The banner or token on a research preview MCP tunnel's page in claude.ai decides which leak response to follow. The **Beta** badge doesn't decide it. A banner that says "This is a beta tunnel" leads to steps that archive the tunnel permanently. A page that says "Use connect tokens for this tunnel," or that shows a **Beta token**, leads to a different set of steps.